# Porting inventory: what to replace when an application moves to Claude Platform on AWS

List every platform capability that the application touches before moving it from the first-party Claude API to Claude Platform on AWS. The endpoints and model IDs are the same, but the items below are not currently available.

| Found in the application | What to do on Claude Platform on AWS |
| --- | --- |
| OAuth authentication | Switch to SigV4 or an API key. |
| Signing in with Claude (beta) | Create the app in an organization on the first-party Claude API. |
| OpenAI-compatible API endpoints | Call the Claude API endpoints directly. |
| Fast mode | Remove it. |
| MCP tunnels | Use MCP servers exposed over the public internet, the only kind supported. |
| Linked billing (beta) | Plan without it. |
| Workload authorization grants (beta) | Plan without them. |
| Claude Code workspace with automatic rate limits, Claude Code Analytics API | Read Claude Code usage in the general usage view, because it has no dedicated screen. |

Choosing where inference runs remains possible. With the Python SDK, a ported call passes `inference_geo` through the `AnthropicAWS` client:

```python
from anthropic import AnthropicAWS

client = AnthropicAWS()
message = client.messages.create(
    model="claude-sonnet-4-6",
    max_tokens=1024,
    inference_geo="us",
    messages=[{"role": "user", "content": "Draft a commit message."}],
)
print(message)
```

Check the model on each such call. Claude 4.6 and later models, including Claude Sonnet 4.6 above, accept the parameter. A request that sends `inference_geo` to an earlier model, such as Claude Haiku 4.5, comes back with a 400 error.